**SEP-2207 warning: client metadata is self-reported**

SEP-2207, a Model Context Protocol (MCP) proposal created 2026-02-04, cautions that client metadata may not be sufficient for deciding whether to issue refresh tokens. The metadata is self-reported, so a malicious actor could register a client that claims `refresh_token` grant support in order to obtain long-lived tokens. Authorization Servers MAY use a risk-based assessment step to apply additional restrictions, such as domain allowlists, reputation checks or verification requirements, rather than relying solely on client metadata claims.